The design-playground template in the Playground plugin's playground skill (anthropics/claude-plugins-official) lists example topics for interactive HTML playgrounds, several of them about single components. A button style explorer covers radius, padding, weight and hover/active states. A card component playground covers shadow depth, radius, content layout and image. A modal/dialog playground covers width, overlay opacity, entry animation and corner radius.